**Worked example: connecting three systems to Claude with MCP**

Suppose a software team wants Claude to work with Linear, with Sentry and with a large in-house database of product records that has no MCP server. The Model Context Protocol (MCP) is the open standard that connects language models to external systems, and an MCP server is how an application makes its tools and data available. Anthropic's October 31, 2025 article on MCP offers two paths, chosen according to need: pre-built Connectors in Claude, or custom MCP connections. This team needs both.

**Linear and Sentry take the first path.** Anthropic lists both among Claude Connectors, Linear for issue tracking and Sentry for error tracking. By Anthropic's account, configuring each connector takes just a few seconds, and it then becomes part of Claude's working context. Nobody on the team has to write code for this step.

**The in-house database takes the second path.** With no existing server, a developer who knows TypeScript or Python has to build one. The Model Context Protocol quickstart provides working examples to modify.

**The size of the database is the remaining question.** MCP includes features for it. Pagination, filtering and partial responses are supported so that large datasets are handled efficiently, and response streaming prevents timeouts on large data operations.

The team ends up with two connectors added from Claude's library and one custom server, all following the same protocol.